Warranty exposure is the risk attached to putting "Guaranteed" in marketing copy. For that reason, the word belongs in an asset only when a real guarantee, with terms, is on offer from the company. This condition is set out in marketing-claims-review, the skill for reviewing marketing copy in the product-legal plugin of Anthropic's claude-for-legal GitHub repository, which treats "Guaranteed" as an absolute claim.